**Beginner here. Where does the `try` go when I use `client.messages.stream` in Python? I want a friendly message if the Claude API says it's overloaded while text is coming in.**

Wrap both the `with` block and the loop that reads the text, since the error can appear while you iterate. An overload sent mid-stream is raised as `anthropic.APIStatusError`, so catch that class and test `e.type`. This example needs the latest version of the Anthropic Python SDK:

```python
import anthropic

client = anthropic.Anthropic()

try:
    with client.messages.stream(
        model="claude-opus-5-6",
        max_tokens=1024,
        messages=[{"role": "user", "content": "Write a haiku about rain"}],
    ) as stream:
        for text in stream.text_stream:
            print(text, end="", flush=True)
except anthropic.APIStatusError as e:
    if e.type == "overloaded_error":
        print("\nOverloaded:", e.api_message)
    else:
        raise
```

The `raise` in the `else` branch lets all other error responses propagate rather than vanish.